**Q: Beyond join and leave, what does the Zoom Video SDK for Linux offer?**

The Zoom plugin's `video-sdk/linux` skill, published in Anthropic's knowledge-work-plugins repository, lists these features alongside session management (joining and leaving sessions):

- Cloud recording saves sessions to Zoom cloud.
- Live streaming sends a session to RTMP endpoints such as YouTube.
- Chat and commands provide in-session messaging and command channels.
- Live transcription gives real-time speech-to-text.
- Subsessions provide breakout room support.
- Whiteboard features allow collaborative whiteboarding.
- Annotations apply to screen shares.